More than 10k words is the size at which a reference file counts as large in Anthropic's plugin-dev toolkit. Past that threshold, the author of a Claude Code plugin skill is advised to write grep search patterns into the skill's `SKILL.md` file. The recommendation applies to documentation stored in the `references/` directory, and it is listed as a best practice in plugin-dev's skill-development skill.